While clearing temporary folders from a photo-processing project, Hana sees Claude Code stop on a cleanup line that looks harmless to her:

```bash
find . -name '*.tmp' -exec sh -c "rm -rf \"$1\"/*" _ {} \;
```

The double quotes are the cause. With a double-quoted `-c` script, the invoking shell expands the variables before the inner shell receives the script. This command therefore expands to a removal from the filesystem root once for every match. Claude Code treats it as a critical-path removal, meaning an `rm` or `rmdir` aimed at a protected directory such as the root, the home directory, or the working directory.

Hana can have Claude switch to single quotes, so that `$1` is bound to a real value. Claude Code doesn't flag this form:

```bash
sh -c 'rm -rf "$1"/*' _ {}
```